# Moving an app from ES256 to RS256: questions and answers

These answers concern signing in with Claude, a Beta Service on Claude Platform in which an app learns who a person is from a signed ID token.

**Which algorithm does an app start with?**
ES256. An app gets RS256 only after it is switched in the Claude Console.

**The discovery document lists `ES256` and `RS256`. Should the verifier always accept both?**
No. An app uses one of them, and its verifier should accept just that one. The exception is while a switch is under way.

**Are the RSA keys published somewhere else?**
Both kinds of key are in the set at `jwks_uri`, which is `https://identity.anthropic.com/users/jwks.json`. RS256 uses its RSA keys, and ES256 uses its P-256 elliptic curve keys. Every key carries a `kid` and an `alg`, and each ID token's header repeats those two values for the key that signed it. Selecting by the header leads to the right key under either algorithm.

**Do people who signed in before the switch keep the old algorithm?**
They don't. Refreshes obey the app's setting, so once the switch has taken effect, a refresh for a long-standing user returns an ID token signed with the new algorithm.

**Which code paths does that touch?**
The sign-in callback and the refresh path both. The second runs whenever the app wants a current ID token, such as to see whether a person's access has ended. It sends a token request with `grant_type` set to `refresh_token` and the stored `refresh_token`, under sign-in's own refresh rules, which replace those for billing connections. A verifier on that path left pinned to ES256 would reject the RS256 tokens.